**Display and discovery fields in a Claude Code marketplace plugin entry**

`description`, `displayName`, `category`, `tags`, `relevance`, and `metadata` are optional fields in a plugin entry of a Claude Code `marketplace.json`. `description` appears in `/plugin` listings and details. `displayName` is the human-readable name in the UI; if neither the entry nor `plugin.json` sets it, users see the plugin's `name`. `category` is a free-form string for organizing the catalog, and `tags` is an array of free-form strings for search. `relevance` holds signals that tell Claude Code when to suggest the plugin. `metadata` is a free-form object that Claude Code doesn't read.

```json
"displayName": "Code Formatter",
"category": "productivity",
"tags": ["format", "style"]
```